While testing her integration with a code-hosting service, a platform engineer notices that the agent struggles to pick the right function from a long list of vaguely labeled ones. She wants a convention for relabeling them.

The mcp-builder skill, Anthropic's guide to building MCP (Model Context Protocol) servers in the anthropics/skills GitHub repository, treats this under tool naming and discoverability. It recommends clear, descriptive tool names because they help agents find the right tools quickly. Two practices are named: consistent prefixes and action-oriented naming. The skill's examples show both:

```
github_create_issue
github_list_repos
```

Each name begins with the same prefix, `github_`, and continues with an action (create, list) and the thing acted on. She can rename her server's tools on that pattern, giving all of them one shared prefix.